`OTEL_METRICS_INCLUDE_ENTRYPOINT=true` makes Claude Code add the `app.entrypoint` attribute, which records how a session was launched, to its OpenTelemetry metrics and events. For Claude Tag sessions the value is `claude-in-slack`, so filtering on it picks those sessions out. The variable defaults to false. For Claude Tag, set it in the cloud environment's variables, because server-managed settings don't configure those sessions.

```text
OTEL_METRICS_INCLUDE_ENTRYPOINT=true
```